**Q: Our plan is to move every late-arriving tool into a `tool_definition` in a system message, including browser use for the research step. Anything that won't fit that design?**

Browser use won't, and neither will computer use. During the `inline-tools-2026-09-15` beta on the Claude API, those two tools cannot be defined in a message. Defining by value means placing the full tool entry inside a `tool_addition` block, and that route is closed to them.

Declare them in the `tools` array from the first request instead, then add them by reference with an appended `role: "system"` message when the research step begins. No extra tool-change header is required for that, because `inline-tools-2026-09-15` also covers changes by reference. Leave `tools` exactly as first sent on all later requests.